**`fallbacks`, `speed` and moving a paused turn to a batch**

`fallbacks` and `speed` (C#, Go: `Fallbacks`, `Speed`) restrict where a Claude turn can be resumed under the Resumable Messages beta: a turn that sets either one can't move to a Message Batch. Other turns should also resume on the endpoint where they paused. Switching between a batch and `/v1/messages` might make the request fail with the error `resumption_token_unusable`.